**Looking for a secret in the config and not finding it**

After connecting Claude Code to a billing service, Annika opens her configuration to double-check what she entered. The app's secret is nowhere in it, and she worries that it was never saved.

The absence is by design. The billing service is an MCP (Model Context Protocol) server that uses pre-configured OAuth credentials, and Annika supplied the client secret through the `--client-secret` flag when she added it. Claude Code stores that secret securely in the system keychain on macOS or in a credentials file. It isn't written to the config.

To verify that OAuth credentials are configured for the server, Annika can run:

```bash
claude mcp get my-server
```

When she authenticates with `claude mcp login` or from `/mcp`, Claude Code uses the stored secret without prompting for it.